**Memo to an engineering manager: which numbers to ask for**

Your team is moving an agent to Claude Fable 5.2 on the Claude API. That model has preserved thinking: the API checks each replayed thinking block against the conversation that produced it, and a block that follows an edited turn is dropped (`drop_block` mode) or rejected (`error` mode). The team will replay a test slice of captured conversations and bring you results.

Ask for two figures. The first is the share of conversations that have a first break, which is the baseline for the migration. The second is the first-break turn of each conversation, which engineers compare with the request-building code to find the edit.

Decline a raw total of `input_transformations` entries, the per-response records of dropped blocks. A stale block is rejected again whenever a later request includes it, so the total grows with conversation length. Take a conversation of ten turns whose history is edited once, at turn 3. Eight responses carry entries, yet there is a single break. The sound unit is new dropped blocks per conversation.

When someone reports zero, ask one more question: did the slice replay thinking on most turns? If it did, zero is the result you were hoping for. If it did not, the measurement is broken. Should production traffic truly contain little thinking, the report can record low exposure to the check, but it cannot call that a pass.